**Adding the audience to a competitive comparison prompt**

Adding the audience is a way to get a better draft of a competitive comparison from Claude Cowork. A short phrase in the prompt is enough, such as "for an enterprise security buyer" or "for a mid-market ops lead." With the buyer named, the win/lose framing, meaning the account of where you beat the competitor and where they beat you, shifts toward what that particular buyer cares about.